**Listing plugins for a nightly security inventory**

`GET /v1/organizations/plugins?limit=100` lists plugins in a Claude Enterprise organization through the Plugins API. A nightly security job pages through it until `next_page` is `null`. On every run, the job reads two fields for every plugin: `reach`, which summarizes how far the served version reaches on members' machines and beyond, and `content_scan`, the scan result. The full list also reveals removals, since a plugin removed by a Git synchronization or an account deletion disappears without an event.